**Q: Started a Claude Code session in my terminal. Can I pick it up in Claude Desktop, or do I start over?**

You can pick it up. Claude Desktop v1.40609.0 (2026-08-27) added the `/resume` command to Code:

```
/resume
```

The command searches the Claude Code sessions that were started from your terminal and lets you continue one in the app. The session carries on with the same transcript, so the earlier conversation is still there. The search covers sessions started from the terminal on this computer, so use `/resume` in Claude Desktop on the machine where you began the terminal session.